A consultant divides her month among an insurer, a hospital group and a drug developer. She would like one healthcare setup for Claude that serves all three clients, but she worries about carrying tools that most of her projects never touch.

Claude for Healthcare, in Anthropic's GitHub repository anthropics/healthcare, is a single plugin built for that spread of work. It bundles skills, which are procedures Claude reads, for payer, provider, pharma, research and general engineering audiences. A skill loads only when it is relevant, so the bundle stays cheap. She installs the plugin once and uses whatever applies: `prior-auth` for payer or provider work, `clinical-trial-protocol` for pharma. The plugin is experimental and is provided as-is for evaluation against test or sandbox systems.